**Can a dropped thinking block be restored later?**

No. If application code sent a request without some of Claude's earlier reasoning, every later request in that conversation should leave it out too. This holds on the Claude API for models with preserved thinking, Claude Opus 5.5 among them. Two related limits apply when choosing what to drop. Splitting a run of consecutive thinking blocks within a turn isn't an option, since the API checks them together. And while Claude's tool call is still open, return that turn's thinking so the round is completed with the reasoning behind it.